# Briefing: code execution result types in the Claude beta Messages API

**Subject.** The Claude beta Messages API defines several types that describe what a code execution tool result contains. This briefing covers the result content, the error codes and the output block.

**Result content.** `BetaCodeExecutionToolResultBlockContent` is a union, meaning that a value takes one of several listed types. It has three members: `BetaCodeExecutionToolResultErrorObject`, `BetaCodeExecutionResultBlock` and `BetaEncryptedCodeExecutionResultBlock`. A parallel param union, `BetaCodeExecutionToolResultBlockParamContent`, also has three: `BetaCodeExecutionToolResultErrorParam`, `BetaCodeExecutionResultBlockParam` and `BetaEncryptedCodeExecutionResultBlockParam`.

**Error codes.** `BetaCodeExecutionToolResultErrorCode` is limited to four strings:

- `"invalid_tool_input"`
- `"unavailable"`
- `"too_many_requests"`
- `"execution_time_exceeded"`

A program that branches on this type therefore has four cases to cover.

**Output block.** `BetaCodeExecutionOutputBlock` has two fields. Its `type` is `"code_execution_output"`, which is also the default, and its `file_id` is a string. `BetaCodeExecutionOutputBlockParam` has the same two fields with the same `type` value. The object below fits either type, with a placeholder standing in for the identifier.

```json
{
  "type": "code_execution_output",
  "file_id": "<file id>"
}
```